**Q: When does Anthropic use my Claude chats for training? Short version, please.**

For consumer accounts (Claude Free, Pro and Max, plus Claude Code used from those accounts), there are three situations in which Anthropic will use your chats and coding sessions, including to improve its models:

1. You choose to allow your chats and coding sessions to be used to improve Claude.
2. A conversation is flagged for safety review.
3. You explicitly opt in to training some other way, for example by joining the Trusted Tester Program.

Incognito chats aren't used to improve Claude even with Model Improvement enabled. Thumbs up/down feedback has its own rules and may also be used for training, as applicable laws permit. Claude for Work and the Anthropic API are covered separately.